Swapping a placeholder for the true secret as a request leaves the sandbox lets a Claude Managed Agents (beta) agent authenticate without ever seeing the key. The sandbox stores an opaque stand-in, and substitution happens at egress. The technique suits clients that transmit the secret value verbatim in their outbound requests. The vault credential type behind it is `environment_variable`. It does not yet work with self-hosted sandboxes, where a proxy that you run, replacing placeholders with real secrets on outgoing traffic, achieves the same result.